A home-renovation estimator moves through phases: measuring, materials, then quoting. At each phase the code rewrites the instructions and swaps in a different tool list. The developer also wants to quit re-uploading the long conversation on every Claude API call.

The two goals collide. A message thread, which lets later calls send only their new messages, holds part of the request fixed. It clashes with anything that changes a setting mid-conversation:

- an edit to `system` or `tools`, as this estimator makes at each phase
- a model router that picks a different model along the way
- a top-level change of effort or thinking

Before adding the `thread` field, the developer should list every setting that the estimator changes after the first call and check each one against the field rules and unsupported features in the Message Threads documentation.